A team behind an invoicing tool updates the Anthropic PHP SDK within the same major version. While reviewing the change, a developer notices that the editor's type hints for some SDK methods have become more precise. She wonders whether the release should have carried a new major version number.

The SDK's versioning policy explains the release. The `anthropic-ai/sdk` package follows SemVer, the semantic versioning convention under which breaking changes are signaled by a new major version. It also defines one category as non-breaking: improvements to its PHPDoc type definitions. PHPDoc types are annotations in comments, and they are not runtime types.

A refinement to those annotations therefore does not count as a breaking change for this package. The invoicing team can expect such improvements to arrive without a major bump, and it checks any tooling that reads PHPDoc after each SDK update.